When the same document needs to be consulted in more than one Claude conversation, such as a style guide used for many drafts, it belongs in the Files section of a project. Files stored there serve as lasting reference from one conversation to the next. For material that matters only to one discussion, Claude also accepts uploads directly to an individual chat.